`"type": "limited"` in the `networking` value of a Claude Managed Agents (beta) cloud environment, paired with an explicit host list in `allowed_hosts`, is how network risk is reduced. For an agent that installs packages, this value opens `api.example.com` together with the package manager hosts, a set of public package registries and code hosts:

```json
{
  "type": "limited",
  "allowed_hosts": ["api.example.com"],
  "allow_package_managers": true
}
```

The alternative mode, `unrestricted`, is meant only for agents that must reach sites that cannot be listed in advance.